**Q: We're a consultancy, and I'd love to see Claude Desktop usage broken out by which client the work was for. Is there anything built in?**

Yes, in beta. Claude Desktop on 3P (third-party deployments) has a `usageTags` key, called "Tags" in the app and available since version 18.57950.0. It is an array of objects, each defining a tag that users add to projects and, if you allow it, to chats and sessions. The tags are meant for your collector or model provider.

Every tag needs a `name` of up to 64 letters, digits, dots, hyphens and underscores. A tag named `client` is sent as `claude.project.client`. It keeps that name for chats and sessions too, even though it contains the word "project".